Remove Workspace From Service Account, the Claude API endpoint at `DELETE /v1/organizations/service_accounts/{service_account_id}/workspaces/{workspace_id}`, cannot delete a service account's implicit membership in the default workspace. An implicit membership is one that is not backed by an explicit membership row. A DELETE aimed at it returns 200 but is a no-op: nothing changes and the membership persists. For the default workspace, a 200 response is therefore not proof that the service account was removed.